`bedrock` and `aws` are two separate pip extras of the Anthropic Python SDK, the `anthropic` package for using Claude from Python. An extra is the optional add-on named in square brackets after the package name. The `bedrock` extra adds Amazon Bedrock support, and the `aws` extra adds support for Claude Platform on AWS.

```bash
# For Amazon Bedrock support
pip install "anthropic[bedrock]"

# For Claude Platform on AWS support
pip install "anthropic[aws]"
```